**My `Err(CallError::Api(error))` arm is supposed to log every failure, timeouts included, since a timeout is an API problem. Correct?**

Not in the Claude API Rust SDK. A request that times out comes back as a variant of its own, `CallError::Timeout(error)`, so an arm written for `CallError::Api` never sees it. Give timeouts a separate arm, and end with a catch-all that hands any remaining error to the caller:

```rust
use anthropic::CallError;

match client.messages().create(params).await {
    Ok(message) => println!("{}", message.text()),
    Err(CallError::Api(error)) => eprintln!("API error: {error}"),
    Err(CallError::Timeout(error)) => eprintln!("Timed out: {error}"),
    Err(error) => return Err(error.into()),
}
```

The `.into()` in the final arm converts the error to your function's error type. The `anthropic` crate is in beta, so a minor release can change its interface.